**Can I keep the latest exchanges intact and skip the wait, both at once?**

*The basic on-demand compaction loop for the Claude API works in my prototype, but it blocks the app and flattens everything into a summary. Must I choose which problem to fix?*

You can fix both. The basic loop for compaction on demand (beta) summarizes the whole conversation while your application waits, and two options change how it runs:

- **Keeping recent turns:** the last few turns reach Claude word for word, and the summary covers only the older turns.
- **Compacting in the background:** the request runs while work continues, and you swap the compaction block in when it arrives.

The two can be combined. If you send thinking blocks back on a model with preserved thinking and use either option, check the conditions that keep that thinking valid.